The "Claude Code: Foundations" webinar from Anthropic teaches how to hand Claude Code its first task. The steps are installing the CLI, pointing it at a real repo, and running the agentic loop on a live bug. That loop has four parts: read, plan, act, observe.